**If I send in a vulnerability report for Claude for Financial Advisors, will anyone see it, and can I count on it getting fixed?**

Someone will receive it, but a fix isn't promised. Anthropic's security policy for anthropics/claude-for-financial-advisors describes the repository as a reference implementation that is not actively monitored. Reports filed through HackerOne, the platform where Anthropic manages its security program, do reach Anthropic's security team. What happens afterward carries no commitment: in the policy's words, "fixes to this repository are best effort and not guaranteed." The repository's README makes a similar statement about maintenance generally, noting that issues and pull requests may not receive a response and that the project is provided AS IS, without warranty.